**How long should a reply from /draft-response be? Same for chat and email?**

No, the length depends on the channel. The `/draft-response` skill, part of Anthropic's customer-support plugin in the anthropics/knowledge-work-plugins repository, drafts customer-facing replies and sets a separate guideline for each medium. A chat or instant message runs 1-4 sentences and gets to the point immediately. A support ticket response is 1-3 short paragraphs, kept structured and scannable. An email can reach 3-5 paragraphs at most, a ceiling that the skill explains with the words "Respect their inbox." Chat is therefore measured in sentences, while tickets and emails are measured in paragraphs.